**Credential-injecting proxy for outbound tools**

A credential-injecting proxy adds API keys to a request after that request has left the container. In a hosted Claude Agent SDK deployment, this is the recommended way to authenticate calls to outbound tools. Route those calls through the proxy and keep the tool credentials out of the agent's environment. The work is divided in two: the agent makes the call, and the proxy adds the credential.